While preparing Claude Code for a parks department, a desktop technician notices that several required variables in the configuration are deliberately blank. His devices reach the internet directly, so he considers adding the proxy variables with blank values too, for tidiness.

That would be a mistake. For Claude Code connected to Claude for Government, where it is in early access, the managed settings (the configuration that administrators deploy to each device) should omit `HTTPS_PROXY`, `HTTP_PROXY`, and `NO_PROXY` from the `env` block when devices connect directly. An empty string is not neutral: it switches off a proxy that a user would otherwise use.

Blank values are correct for other entries, such as `ANTHROPIC_CUSTOM_HEADERS`, `CLAUDE_CODE_EXTRA_BODY`, and `CLAUDE_CODE_EXTRA_METADATA`, which must be empty strings. The proxy variables belong in the block only when the agency manages a web proxy and has real values to supply.